Omar runs builds for a large monorepo and wrote a small logger that records where Claude Code looks for files by name. It crashes on some calls because the directory it expects is missing from the input.

His logger is a `PreToolUse` hook, a handler that Claude Code runs before a tool call, and it matches `Glob`, the tool that finds files matching a glob pattern. That tool's `tool_input` carries `pattern`, a string such as `"**/*.ts"`, and `path`, the directory to search in. The `path` field is optional: when it is absent, the search uses the current working directory. Omar's fix is to treat a missing `path` as that default.

```python
import json, sys

tool_input = json.load(sys.stdin)["tool_input"]
pattern = tool_input["pattern"]
where = tool_input.get("path", "(current working directory)")
```